**`previous_message_not_found` and `unavailable`**

`previous_message_not_found` and `unavailable` are two results of cache diagnostics, the opt-in Claude API feature that compares consecutive requests server-side on platforms that offer it. Both mean that no comparison was made, so neither identifies a point where the prompt-cache prefix diverged. `previous_message_not_found` has three typical causes: the previous request omitted the `diagnostics` object, it ran in another workspace, or it is too old. Sending the `diagnostics` object on every request avoids the first cause.